**Question:** I've got several `/loop` tasks going in Claude Code and I suspect one is eating tokens. How do I find out which?

**Answer:** Open `/usage`. Claude Code 2.1.243 added a Loops breakdown there, meant to make runaway or chatty `/loop` tasks easy to spot. For each loop it shows four things: the run count, total tokens, tokens per run, and the last run.

The same release also made loops quieter in the terminal. When consecutive `/loop` wake-ups find that Claude has nothing to do, they now fold into a single line instead of each one being printed separately.